**Does a burst of 30 back-to-back tool calls count as 30 toward the Claude API's 20-block cache lookback?**

No. The lookback is the 20-block window in which the cache searches backward for a previous entry, and it is counted in positions. A run of consecutive `tool_use` blocks collapses to one position, and a run of `tool_result` blocks likewise collapses to one, so 30 consecutive calls don't use up the window.

Trouble starts when a single turn appends more than 20 positions after that collapsing. The lookback can then miss the entry that the previous request wrote. Automatic caching (the top-level `cache_control` field) is the wrong tool for such turns, so use explicit `cache_control` breakpoints on content blocks, and confirm the result through `cache_read_input_tokens` in the response's `usage` object.